**Deciding who holds the roles when Claude reads your buckets**

Priya runs operations at a logistics firm and wants Claude in Slack to read shipment files from Google Cloud without storing a key anywhere. Her cloud engineer asks, "Which account do I give the permissions to?"

A Google Cloud identity connection in Claude Tag fits: Claude exchanges a short-lived token at a workload identity pool instead of holding a service account key. Access takes one of two forms. Either IAM roles go directly to the federated identity, or Claude acts as a dedicated service account that holds the roles.

The choice carries into the console. On the **Federated agent access** page, under **Cloud roles**, an organization Owner or an admin with full Claude Tag management permission fills **Service account to act as (optional)** with the account's email, or leaves it empty so that Claude acts as the federated identity itself.